**`sweep.jsonl` (Claude Cookbooks latency optimization results)**

`sweep.jsonl` is a data file of about 8.4 MB in the `latency_optimization/results` folder of the anthropics/claude-cookbooks repository. Each of its lines is one task attempt, and every one ran with prompt caching on, so the `caching` field reads "on" throughout. The sweep covered 33 settings in 3 rounds. Of the 15,246 task attempts that were run, 15,172 count.